Wanjiru maintains the iPhone app for a chain of garden centers. She has described the support session she wants, with its channel and identifier filled in, and now needs to know which calls put Zoom's screen in front of the customer and in what order.

The Zoom plugin, a partner-built Claude plugin in Anthropic's knowledge-work-plugins repository, lists the order in its contact-center iOS lifecycle reference. Once the `ZoomCCItem` is prepared with a channel type and an `entryId` or `apiKey`, the Zoom Contact Center iOS SDK pattern continues this way:

1. Get the service instance.
2. Set its delegate.
3. Call `initialize(with:)`.
4. Call `login()` where required.
5. Call `fetchUI` and push the returned view controller.

Two details matter for Wanjiru. The delegate is set before `initialize(with:)`, and `login()` is conditional. Her app pushes the view controller that `fetchUI` returns.